An on-call developer loses half a working day each time a customer reports a bug, mostly in finding out what broke. Engineers at Eve Legal, an AI platform for plaintiff-side law firms, built an internal system for that problem and named it Wall-E. It is a Claude-powered developer productivity system, part of Eve's practice of building Claude Code into every engineering workflow. The trigger is a support ticket or production incident hitting Slack. Wall-E then spins up an isolated environment, where Claude agent loops debug the issue and open a merge request. According to Anthropic's case study on Eve, this cut engineering triage from three to four hours down to minutes. Wall-E is Eve's own internal tool, used on the company's engineering work.